# A pairing session about wasted round trips in computer use

Two developers were reading the logs of an agent that drives a desktop through Claude's computer use tool (`computer_toolset_20260801`, model `claude-opus-5-6`).

**Ines:** This turn holds a single `screenshot` call. Why spend an API request on that?

**Tomas:** Look at the turn before it. Claude sent a batch action, meaning several `tool_use` blocks in one response that we run in order. It was `left_click`, then `type`, and we answered both with `OK`.

**Ines:** Can't Claude just look at the screen?

**Tomas:** It isn't connected to the environment. Our application receives its requests, performs them on our desktop, captures results such as screenshots and command outputs, and returns them. The program repeating that exchange is the agent loop, the core of the integration.

**Ines:** Most batches in this log end with `screenshot`.

**Tomas:** That's typical with this toolset. Claude checks the outcome before determining its next step, but not every batch ends that way.

**Ines:** What can we do about the exceptions?

**Tomas:** We can prompt Claude to close every batch with a screenshot. We can also capture one ourselves and attach it to the batch's last result as an extra `image` block:

```json
{
  "type": "tool_result",
  "tool_use_id": "toolu_01Ppr3sZ3TnE9m6VUu4RyH2K",
  "toolset_name": "computer",
  "content": [
    { "type": "text", "text": "OK" },
    {
      "type": "image",
      "source": {
        "type": "base64",
        "media_type": "image/png",
        "data": "iVBORw0KGgo..."
      }
    }
  ]
}
```

**Ines:** So the current screen always arrives, and the extra request disappears.

**Tomas:** Yes, one round trip is saved compared with waiting for Claude to ask.